**System browser or Entra broker for Workforce Identity sign-in**

By default, Claude Desktop on 3P opens the system browser when a user signs in to your identity provider through Workforce Identity for Google Cloud's Agent Platform (formerly Vertex AI). That flow needs a loopback redirect URI registered with the provider: `http://127.0.0.1/callback` for Entra, and the form `http://127.0.0.1:<port>/callback` in general. The alternative is to run sign-in through the operating system's Microsoft Entra broker. You pick between them by setting `inferenceVertexWorkforceAuthFlow` to `browser` or `broker`, a choice available from version 1.25927.0.